**Grader, harness or structure**

"Is the failure the grader's, the harness's, or structural?" is the diagnostic question for a stalled feature in eval hill-climbing, where a Claude-powered app is changed and re-scored round after round on a fixed eval. It becomes due once a feature has not moved in three rounds, which marks a wall. The question has to be settled before more content is written for that feature, since the cause may lie in how the case is graded, how it is run, or a structural limit.